Hiro works on computer vision and wants the picture from one Zoom participant delivered frame by frame to his C++ code on a Linux server.

The Zoom Meeting SDK for Linux delivers raw video to a delegate class. His code includes `rawdata/rawdata_renderer_interface.h` and `rawdata/zoom_rawdata_api.h`, then implements `IZoomSDKRendererDelegate` with `onRawDataFrameReceived(YUVRawDataI420*)`, `onRawDataStatusChanged` and `onRendererBeDestroyed`. After joining the meeting, it calls `createRenderer`, sets a resolution such as `ZoomSDKResolution_720P`, and subscribes to a user's video with `RAW_DATA_TYPE_VIDEO`. This follows the example in the Zoom plugin for Claude:

```cpp
#include "rawdata/rawdata_renderer_interface.h"
#include "rawdata/zoom_rawdata_api.h"

class ZoomSDKRenderer : public IZoomSDKRendererDelegate {
public:
    void onRawDataFrameReceived(YUVRawDataI420* data) override {
        // handle each frame here
    }
    void onRawDataStatusChanged(RawDataStatus status) override {}
    void onRendererBeDestroyed() override {}
};

// Subscribe after joining
IZoomSDKRenderer* videoHelper;
ZoomSDKRenderer* videoSource = new ZoomSDKRenderer();

createRenderer(&videoHelper, videoSource);
videoHelper->setRawDataResolution(ZoomSDKResolution_720P);
videoHelper->subscribe(userID, RAW_DATA_TYPE_VIDEO);
```

`userID` identifies the user whose video he wants.